**Building up a `POST /v1/agents` body in three steps**

This exercise grows a Claude Managed Agents definition from the smallest valid request. An agent is the stored, versioned configuration that sessions later reference by ID.

**Step 1: the two required fields.** Only `name`, a human-readable string, and `model` must be present.

```json
{
  "name": "Changelog summarizer",
  "model": "claude-opus-5-6"
}
```

The remaining fields (`system`, `tools`, `mcp_servers`, `skills`, `description`, `multiagent` and `metadata`) are optional.

**Step 2: switch `model` to its object form.** A bare model ID string works when no model settings are needed. The alternative shape is `{id, speed?, effort?, inference_geo?}`, in which the question marks flag optional keys.

```json
{
  "name": "Changelog summarizer",
  "model": {"id": "claude-opus-5-6", "effort": "high"}
}
```

`effort` accepts `low`, `medium`, `high`, `xhigh` or `max`. `speed` selects fast mode on a model that has it, as in `{"id": "claude-opus-5-5", "speed": "fast"}`. `inference_geo` takes `"us"` or `"global"` and returns a 400 on a model that does not support geographic inference pinning. A session that overrides `model` replaces this whole object, so the agent's `effort` does not carry over and must be set again inside the override.

**Step 3: add a prompt beside the other fields.**

```json
{
  "name": "Changelog summarizer",
  "model": {"id": "claude-opus-5-6", "effort": "high"},
  "system": "Summarize each changelog in five bullet points."
}
```

Notice that `system` is a sibling of `name` and `model`. The agent API is flat, with no `agent:{}` sub-object around the configuration. If you later attach skills, the `skills` array joins at the same level and holds up to 500 skill references.